**Q: I've never worked in a law office. Why was paperwork such a burden for personal injury firms before tools like EvenUp?**

Personal injury cases run on documents: demands, negotiation sheets, discovery responses and medical summaries. Each has to be formatted correctly, factually airtight and written in a tone that matches the firm. Before EvenUp, an AI platform for these firms, all of that was done manually. At one Ohio-based firm, paralegals built medical chronologies and totaled bills by hand, which took 8 to 15 hours for each case. The records themselves made it harder. Emre Yamangil, Principal Machine Learning Engineer at EvenUp, said: "The same visit could be documented three different ways by three different providers."